Reusing a code execution sandbox in a hand-written Claude API loop normally means passing back the last container ID on every later request, so that files survive a `pause_turn` resume. Requests that also use Skills need to carry the Skills list alongside that ID, and both travel in one value. In Python notation:

```python
container={"id": <id>, "skills": [...]}
```

Here `<id>` stands for the last `container.id` received, kept even if a later response has none. This object is what goes in the `container` parameter.